Conversions broken down by goal can be measured in Claude through the Rampify plugin, and that measurement relies on Rampify's tracking script. Two other measures of results sit alongside it in Rampify's Claude marketplace listing: Search Console performance and campaign tracked links. Of the three, only conversions by goal are listed with the tracking script.